**`installation_settings/{target}` across the life of a pilot**

The Plugins API path `/v1/organizations/plugins/{plugin_id}/installation_settings/{target}` (Claude Enterprise only) handles both ends of a staged rollout. At the start, `POST` to it with a group's `rbac_group_` ID as `{target}` and a setting such as `auto_install`, leaving the organization-wide value at `not_available`. The plugin then reaches that group's members and no one else. At the end, set the organization-wide value first. After that, `DELETE` the path with the group's ID, which puts the group back under the organization's value.